Developers on Sana's team at a travel-booking company push small commits all day. A week after she added their repository, she notices Claude reviewing the same pull request again and again, although nobody chose that behavior.

This is the starting setting in Code Review. Each repository that gets added begins set to review after every push, which runs the most reviews, and more frequent reviews mean more spend.

An Owner or Claude Ship admin can run fewer by changing when reviews run, in **Organization settings > Claude Ship** on claude.ai. Each repository's **Review runs** setting has two alternatives to **After every push**. **Once after PR creation** reviews a pull request when it is opened, reopened, or marked ready for review. **Manual (@claude review)** runs a review on request, through an `@claude review` comment.